**A customer email mistaken for a refund approval**

Suppose a Claude API agent is waiting for a refund's approval when another tool returns a customer's email worded to imitate it. Claude sometimes takes such text for the pending call's true result, and if nothing else checks, the money goes out. The API has no way to stop the confusion, which leaves the planning to the developer's application. This risk of look-alike results comes with async tool calls, which remain running while output from other tools enters the conversation.